**Q: Demos and enterprise proposals are both technical, so the Brand Voice plugin gives them the same tone settings, right?**

Not quite. The guideline template in Tribe AI's Brand Voice plugin for Claude Cowork has a Tone-by-Context Matrix that rates each context on formality, energy and technical depth. Demos and proposals match on only one of those: both are set to high technical depth. A demo or presentation gets medium-high formality and high energy, with the key principle "Show, don't just describe". An enterprise proposal is more formal and calmer, at high formality and medium energy, and its key principle is "ROI and precision". A proposal therefore steps formality up one notch from a demo while bringing energy down from high to medium.